# From notification to action: the switch, fetch, acknowledge pattern

A Claude Managed Agents application that neither polls nor holds an SSE stream open can learn of state changes through webhooks. Anthropic sends only an event type and resource IDs, so after verification a receiver follows three steps.

**Switch.** The JSON body's outer `type` is `"event"`, which gives no basis for a decision. What happened is named one level down, in `data.type`, with values like `"session.status_idled"`.

**Fetch.** Each branch retrieves current state using the ID field named after the resource. A session branch uses `data.session_id`. The generic `data.id` is deprecated and should not drive the lookup. For a session event, the `data` object also includes `organization_id` and `workspace_id` next to `session_id` and `type`, and these tell the receiver where the session belongs.

**Acknowledge.** Responding with any status in the 2xx range confirms the delivery. Anthropic does not demand one specific code.

With the Python SDK and Flask, where `client` is `anthropic.Anthropic()`:

```python
@app.route("/webhook", methods=["POST"])
def webhook():
    try:
        event = client.beta.webhooks.unwrap(
            request.get_data(as_text=True),
            headers=dict(request.headers),
        )
    except Exception:
        return "invalid signature", 400

    if event.id in seen_event_ids:
        return "", 204
    seen_event_ids.add(event.id)

    data = event.data
    match data.type:
        case "session.status_idled":
            session = client.beta.sessions.retrieve(data.session_id)
            notify_user(session)
        case "vault_credential.refresh_failed":
            alert_oncall(data.vault_credential_id)

    return "", 204
```

`unwrap()` needs the raw request body and reads its secret from `ANTHROPIC_WEBHOOK_SIGNING_KEY`. The vault branch shows the same naming habit as the session branch, reading `data.vault_credential_id`. The route ends with 204, and 200 would acknowledge just as well.